**We build on Azure. What's the product called that gives us Claude, and does Microsoft operate it?**

Look for Microsoft Foundry, documented as Claude in Microsoft Foundry. The cloud provider is Microsoft Azure, but for Claude the platform is Anthropic-operated. That puts it in the same group as Claude Platform on AWS and Claude Models on Google Cloud (Anthropic managed), and apart from partner-operated platforms such as Amazon Bedrock.

For sizing, Microsoft Foundry supports Messages and Token Counting requests of up to 32 MB. The 128 MB limit on those endpoints belongs to the first-party Claude API. Consult the Foundry documentation for the current value and for feature availability, which varies by platform.